When a Sentry organization refuses an OAuth token that is bound to a user, the refusal can show up in any of three places. The `mcp-oauth-validate` probe, run by `oauth_setup.py` immediately after the credential is saved, may return `invalid`. MCP tool results may contain a 403 from Sentry. The session may report `mcp_authentication_failed_error`. These signs are documented among the known limitations of the Sentry triage Managed Agents quickstart.